**How do I actually call a Claude model that requires data retention?**

*The Claude API told me "your organization or workspace must have data retention enabled." I'm fine with retention for this model. What's the step, and is there a catch?*

Send your requests from a workspace that has 30-day retention enabled, and the retention requirement behind that 400 `invalid_request_error` is met. The catch is scope. The setting belongs to the workspace, so it covers that workspace's requests to every model. A request from the same workspace to a model with no retention requirement, such as Claude Opus 5.5, is retained too. Review what else runs in the workspace before you enable it. If your error was a 404 from a Claude Mythos model, ask your account team to confirm your access first.